A retailer's security reporting job loops over all of its Claude organizations. It works for the staff workspace on Claude Enterprise. For the organization where engineers build a shopping assistant in Claude Console, the job gets a 404 and finds no sign-off records.

This is expected. Security posture, the claude.ai page that compares settings with Anthropic's recommended controls, is exposed through the Compliance API only for eligible Claude Enterprise organizations. For an organization on another plan, or for a Claude Console organization, the Activity Feed records no Security posture activities and the Security posture endpoint returns 404.

The job should skip Claude Console organizations and organizations on non-Enterprise plans. Its report should list them as not covered, because an empty set of Security posture activities there says nothing about how their settings stand.